A ticket resale marketplace is writing a go/no-go checklist for moving its dispute-summary service from Claude Sonnet 4.6 to Claude Sonnet 5. The draft says "same features, same token counts," and a reviewer doubts both halves.

The first half needs an exception. At its launch on June 30, 2026, Claude Sonnet 5 (`claude-sonnet-5`) supported the same set of tools and platform features as Claude Sonnet 4.6 except Priority Tier, which was not available on it. Any traffic that relies on Priority Tier needs its own line on the checklist.

The second half is wrong. Claude Sonnet 5 used a new tokenizer, the component that splits text into tokens, and it produced approximately 30% more tokens for the same text. The exact increase depended on the content and workload shape, so the team should measure real disputes and treat 30% as an approximation.